**Halting everything that starts work ahead of a database restore**

Nothing should be able to start work while the database of a self-hosted Claude Managed Agents server is restored. Three things need stopping first: the workers you run, the applications calling the server, and the component that starts sandboxes. Pods that already run on Kubernetes survive this step, and any suspect sandbox among them needs its own stop. To halt the component that starts sandboxes, set every `cma-dispatcher` Deployment to 0 replicas on Kubernetes, or stop the service named `sandbox` on Docker Compose.